To give a Claude Code session a worktree that begins from a specific branch that already exists, make the worktree yourself using git. Claude Code's base-branch configuration can't do this job, because it only chooses between the remote's default branch (`"fresh"`) and your local `HEAD` (`"head"`). Naming a branch as the value isn't allowed. The setting with this limit is `worktree.baseRef`, which governs the worktrees Claude Code creates.